**Comparison: `device-system-document` and `data-system-document`**

The Field Classification Guide in the instrument-data-to-allotrope skill, part of Anthropic's bio-research plugin, places two similarly named documents directly under the root of an Allotrope Simple Model (ASM) structure. That root, the `<technique>-aggregate-document`, holds a `device-system-document`, a `data-system-document` and the `<technique>-document[]` array of per-run or per-sequence data. The first two differ in what they describe.

The `device-system-document` covers hardware and firmware. The guide's rule is that a value goes there if it describes the physical instrument and doesn't change between runs.

| Field type | ASM field | Example |
|---|---|---|
| Instrument name | `model-number` | "Vi-CELL BLU" |
| Serial number | `equipment-serial-number` | "VCB-12345" |
| Manufacturer | `product-manufacturer` | "Beckman Coulter" |
| Firmware version | `firmware-version` | "v2.1.3" |
| Device ID | `device-identifier` | "Instrument_01" |
| Brand | `brand-name` | "Beckman Coulter" |

The `data-system-document` covers software used for acquisition, analysis or conversion. A value goes there if it describes software, file metadata or data provenance.

| Field type | ASM field | Example |
|---|---|---|
| Software name | `software-name` | "Chromeleon" |
| Software version | `software-version` | "7.3.2" |
| File name | `file-name` | "experiment_001.xlsx" |
| File path | `file-identifier` | "/data/runs/2024-01-15/" |
| Database ID | `ASM-converter-name` | "allotropy v0.1.55" |

Version strings show the boundary well. A firmware version belongs to the physical instrument and goes to `firmware-version` on the device side, while a software version goes to `software-version` on the data side. Some field names also differ from their everyday labels: an instrument's name is stored as `model-number`, and a file path is stored as `file-identifier`.